**Cowork data outlasts sign-out and removal**

Data that Cowork wrote to a macOS or Windows computer is still there after the person signs out of Claude Desktop, and it also survives their removal from the organization. Under the HIPAA configuration on Claude Enterprise plans, securing and deleting Cowork (local mode) data is the organization's responsibility. An administrator who wants all of it gone when someone leaves can include a wipe of the computer, done through a device management tool, in the offboarding steps.